A university media technician is writing a script that copies Zoom lecture recordings into the course library. He has to choose the moment to begin the download, and two notification names look plausible to him: one says the recording stopped, and another says it completed.

The one to wait for is `recording.completed`. According to the webhooks reference in the Zoom plugin, a partner-built Claude plugin in anthropics/knowledge-work-plugins, this webhook event (a notification sent by Zoom) means "Recording ready for download". The same reference describes `recording.stopped` only as "Recording stopped", with no mention of download readiness.

The technician therefore has his script read the `event` field of each notification and start fetching the lecture when the value is `recording.completed`. He can still log `recording.stopped` to note that capture ended, but the download step is tied to the event that signals readiness.